# Decision record: user-toggled integrations in a TypeScript assistant

**Situation.** Users of our assistant, which runs on Claude Opus 5.6 through `@anthropic-ai/sdk` 1.2.0 or later, can switch integrations on during a conversation. Each switch changes the `tools` list. Two code paths involve message threads, the beta Messages API feature that keeps a conversation server-side for a short time: chat uses the SDK thread helper, and background jobs use the beta tool runner.

**Constraints.**

- The helper rejects a turn with different `system` or `tools` once its thread has a response.
- The runner uses a thread unprompted, because our release ships the helper and our platform supports threads. There as well, `system` and `tools` can't change between turns.

**Options for chat.** We can start a new thread from the helper's `params`, or call `fork` and then `update` the fork before its first turn. Neither saves upload, since both put the complete conversation into a new create request. A fork retains `thinking` and `redacted_thinking` blocks. On Claude Opus 5.6 the tool change invalidates those blocks, and the create request can return a 400.

**Options for jobs.** We can create a new runner, meaning a new thread, per change, or create the runner with `toolRunner({ ..., thread: false })`. Python would write `tool_runner(..., thread=False)`. A new runner that inherits the conversation faces the same thinking-block issue.

**Decision.** Chat restarts from `params` with those blocks removed from `messages`, the one helper route that permits removal. We accept that Claude Opus 5.6 then replies without that earlier reasoning. Jobs whose tools change often run with the thread turned off.